One morning a mobile game studio finds that its nightly bug-triage agent stopped partway through the backlog. The session is paused and shows `budget_reached`. The developer suspects that a month of runs has drained some shared pool.

The cause is narrower than that. The agent is started by a scheduled deployment in Claude Managed Agents (beta), which launches sessions on a cron schedule, and this deployment has a `budget`. The deployment copies that cap onto each session it starts. From then on, the session behaves like any other budgeted session: it pauses with `budget_reached` when its own list cost reaches the cap.

Earlier nights did not count toward the limit. With a cap of `"2000"`, an amount in cents, this one session's list cost reached about $20 USD. The developer can change that session's cap through the session itself, and can update the deployment's `budget` to give later runs more room.